**Q: I've got a Lucidspark board that shows exactly how we like to run a certain workflow. I'd love to turn it into something reusable. Can the Lucid plugin for Claude start from a board like that?**

It can. The skill to use is `creating-lucid-skills`, one of the six skills in the Lucid plugin for Claude. It creates or improves a reusable workflow skill for Lucidchart or Lucidspark, and it accepts three kinds of starting material: a task description, an example board, or existing instructions. Your board fits the second kind. The plugin's listing says the skill is meant for cases such as someone asking to write a Lucid skill.